**Repeating an edited request doesn't make it valid**

On Monday, an agent built on Claude Opus 5.6 rewrites its system prompt and resends old thinking. On Tuesday, it sends the same rewritten prompt again. Tuesday's request matches Monday's, yet the old thinking blocks still fail the prefix check, because the Claude API doesn't compare one request with the last. It measures each block against the system prompt, tools, and messages that existed when Claude generated it. Models with preserved thinking keep a fingerprint of that content in the block's `signature`.